Checking a prior authorization request means confirming the provider, confirming the codes, and finding the applicable coverage policy, and each check has its own tool. WebFetch to the CMS Fee Schedule handles CPT/HCPCS codes, the ICD-10 MCP Connector batch-validates ICD-10 codes, the NPI MCP Connector verifies provider credentials, and the CMS Coverage MCP Connector searches policies. All four run in Subskill 1 (Intake & Assessment) of the Prior Authorization Review Skill, part of Anthropic's Claude for Healthcare plugin.